**When I ask for several pages with the canvas-design skill, how are the later ones meant to relate to the first?**

Anthropic's canvas-design skill, in the anthropics/skills repository, uses the image of a book. For multi-page work, Claude is told to treat the first page as only one page in "a whole coffee table book waiting to be filled." The pages that come after it should be unique twists on the original and memories of it. Together they should almost tell a story, and the skill specifies that this be done "in a very tasteful way." Claude is also instructed to exercise full creative freedom in making them. This guidance applies when extra pages have been requested.